# How to Point the Anthropic Terraform Provider at Claude Platform on AWS

These steps configure the Anthropic Terraform provider, which is in public beta, to manage resources on Claude Platform on AWS.

1. **Find a workspace.** The provider needs the ID of a workspace that already exists, in the form `wrkspc_...`. Google Cloud has the same requirement, and both platforms use your cloud credentials.
2. **Prepare an IAM role.** The provider's documentation says to limit the role to the workspaces and actions that your configuration needs. Allow `aws-external-anthropic:ListModels` as well, so that the provider can check `workspace_id`.
3. **Write the block.** Set `platform` to `aws`, then add the three required values: `aws_region`, `aws_account_id`, and `workspace_id`.

```terraform
provider "anthropic" {
  platform       = "aws"
  aws_region     = "us-east-1"
  aws_account_id = "123456789012"
  workspace_id   = "wrkspc_01..."
}
```

4. **Expect an account check.** Credentials that belong to an AWS account other than `aws_account_id` make the provider stop. Setting the argument to `unchecked` skips that check.
5. **Adjust if you use an API key.** The sensitive `api_key` argument holds an API key or Admin API key. Its environment variable is normally `ANTHROPIC_API_KEY`, but on `aws` it is `ANTHROPIC_AWS_API_KEY`. An API key on this platform requires `aws_account_id = "unchecked"`. The argument conflicts with `auth_token` and `profile`, and it isn't available on `google_cloud` or `bedrock`.

For comparison, a Google Cloud block requires `google_cloud_project`, and its optional `google_cloud_location` is `global` when unset.